# Two families of error codes in the Claude API beta Messages API

The beta Messages API of the Claude API has error codes for web tool results and error codes for resumption, and they belong to separate lists.

**Web tool result codes.** Each web tool has its own type. `BetaWebSearchToolResultErrorCode`, for web search, has six values: `invalid_tool_input`, `unavailable`, `max_uses_exceeded`, `too_many_requests`, `query_too_long` and `request_too_large`. The web fetch type, `BetaWebFetchToolResultErrorCode`, is longer at ten values, which include `invalid_tool_input`, `url_too_long` and `url_not_allowed`. The value `invalid_tool_input` therefore appears in both types.

**Resumption codes.** These concern requests that continue a paused response using `resumption.token`, and each comes with an HTTP status. Two of them show how much the status matters:

| Code | HTTP status | Meaning | What to send |
|---|---|---|---|
| `resumption_token_invalid` | 400 | The token is malformed or was not issued by Anthropic | The token from the paused response, unchanged |
| `resumption_token_check_unavailable` | 529 | The server cannot check the token, for a temporary reason | The same request again |

With the first, the fault is in the token that the caller sent, so the token has to be replaced by the original. With the second, the token stays usable and nothing in the request needs to change. Among the five resumption errors, `resumption_token_check_unavailable` is the only one that returns 529; the other four return 400.